**What should my feature flag check?**

*I'm adding a `show_sources` toggle to an internal tool. Should the code gate it on the model name or on something else?*

Gate it on the API that handles the request. Claude's citations feature, which returns the exact document passages behind each claim, doesn't vary by model: every model supports it in the Messages API. What does vary is the API. The Messages API offers citations, while Managed Agents does not. So `claude-haiku-5-5` and `claude-opus-5-6` can both produce cited responses when called through the Messages API, and no choice of model brings citations to Managed Agents. Turn your toggle on for Messages API traffic, where each `document` block carries `"citations": {"enabled": True}`, and turn it off for anything running in Managed Agents.